Luis is designing the settings page for a CRM whose customers want staff connected from Claude automatically. One customer, a holding company, runs three separate Claude organizations, and his mock-up has room for a single URL.

For Enterprise Managed Auth (Claude Team and Enterprise plans), the product gives these settings to the administrators of each workspace, meaning each customer tenant, and to nobody else:

* A control that turns Enterprise Managed Auth on or off for the workspace.
* A field to set and remove trusted issuer URLs, which identify who may issue the signed identity assertions. It requires `https` and allows Claude issuer URLs.
* The tenant ID, the product's own ID for the workspace, for administrators to copy, if the product uses one.

Each Claude organization has its own issuer, so accepting more than one URL would serve the holding company.